An archive of a Claude Platform workspace is final and ends API key access to it. Within seconds, each Developer API key created for the workspace is archived, and keys scoped to the organization can no longer act in it. Records survive the step: the deactivated workspace keeps its historical data for reporting, and the Admin API continues to list its keys, marked as archived.